**Q: I'm new to managing Claude Desktop on third-party. Which main folders do I delete to reset a device completely?**

The core of a full reset of Claude Desktop on third-party (3P) is deleting two things: the application-data directory and the `~/Claude/` user-files folder. Windows and macOS each have extra folders to delete, and two steps come earlier: ending macOS keychain sign-ins to plugin servers and setting `disableDeepLinkRegistration` to `true` with a quit and reopen.

Two warnings apply. Conversation history exists only on the device, apart from SSH remote sessions and any export or copy, so deleting it can't be undone. And if standard Claude Desktop also runs on the device, its files in `~/Claude/` are deleted along with the 3P files.